Testing a newly added Claude Tag connector inside an older Slack thread can make a working connection look broken. Threads that began before the connector was added receive no notice of it. Two approaches get around this: start a new thread for the test, or stay in the old one and mention the service by name in the request, which lets the connector work there. Without either step, Claude's answer may begin with "I can't reach…".